# Worked Example: From TikTok Ads Data to a Ranked Action

Suppose an owner with TikTok Ads connected runs growth-pulse, the marketing and sales check in Anthropic's Small Business plugin.

**The pull.** The skill has Claude call `report_integrated_get` on the native TikTok Ads connector, comparing the last 7 days with the prior 7. For each campaign it retrieves spend, impressions, clicks, results and cost per result, which lets paid spend be viewed beside the sales it claims to drive.

**The diagnosis.** If spend has climbed and cost per lead has climbed with it, the skill reads that as a saturating channel and not a scaling one. A different pattern, plenty of leads but a shrinking win rate, would direct attention to lead quality or response speed instead of marketing.

**The wording.** The write-up follows `reference/output_template.md`. Numbers come first and each carries its comparison. The skill rejects "paid social performed well" in favor of "paid social drove 41 leads at USD 18 each, down from USD 31 last month." The campaign has to be named, since "Some campaigns underperformed" is called unusable, and marketing terms that the owner does not use are left out.

**The action.** The saturation finding becomes one of exactly three closing actions only if it has three parts:

- what to do, specific enough to start today;
- why, meaning the number from this pulse that justifies it;
- what it's worth, as a rough size of the opportunity or risk.

Its position among the three depends on the size of its impact and not on how easy it is. Had the data honestly shown nothing needing change, Claude is told to say that, because a pulse that manufactures three actions each week teaches the owner to ignore them.